Returning from leave, a litigation support specialist finds that a regulator's inquiry arrived while he was away. He needs to know what happened in what order, what colleagues have already done about it, and whom to call. Three sections of the incident brief in Anthropic's legal plugin match those needs. The brief comes from the `/brief` skill, invoked as `/brief incident [topic]`.

"Timeline" is a chronological summary of events based on the available sources. "Internal Response" reports what response activity has already occurred, based on email and chat. "Key Contacts" names the relevant internal and external contacts identified from the sources. All three draw on what the scan of connected sources finds, so he should also read the final section, "Sources Checked", which records what was searched and what was not available.